A developer moves the backend of a hotel-review summarizer to a new hosting region. Right after the move, every call to the Claude Messages API fails, although the API key is unchanged. The logs show status 403, the error type `permission_error`, and this message:

```
Your IP address isn't in this organization's allowed range.
```

The cause is IP allowlisting, a beta feature that limits an organization's covered requests to trusted IP ranges. When the allowlist is on, an API request to a covered endpoint is rejected if it comes from an address outside the list, and the Messages API reports the rejection with the 403 response above. The new servers send traffic from a public IP address that nobody has listed. An organization admin or owner fixes this by adding that address or its range to the list in the organization's settings.